**How stated intent can get a Managed Agents call allowed**

A tool call that the server would refuse in one Claude Managed Agents session may be permitted in another where the developer's own words support it. Those words are read from `user.message` events and from the description of a `user.define_outcome` event. They do not work as commands, since everything in the session is assessed and not obeyed, and certain calls stay high-risk whatever was written. This weighing of intent belongs to the per-call server evaluation performed under the `auto` permission policy.